**Commands in Claude Code's vim visual mode**

Visual mode in Claude Code's vim editing, entered with `v` or `V`, has commands that act on the selection. `d` and `x` delete it, `y` yanks it, and `c` and `s` change it. `p` and `P` replace it with register contents. `r{char}` replaces every selected character with `{char}`. `~` toggles case, `u` lowercases, and `U` uppercases. `>` and `<` indent or dedent the selected lines, and `J` joins them. `o` swaps cursor and anchor. Text objects such as `iw`, `aw` and `i"` select that object.